**Moving one member or many to group-based access**

Switching a large number of Claude Enterprise members to group-determined access doesn't require editing each person: group mappings can map an identity provider (IdP) group to the "Custom" role. For an individual, the route is the member's role dropdown, where "Custom" is an option. Changing member roles requires being an Owner, a Primary Owner, or holding a custom role with User Management at "Can manage." A dropdown choice reverts to the mapped role at the next full sync if the organization uses SCIM directory sync with group mappings enabled.